Repeated apply failures on one Claude Tag channel or workspace, with none of that resource's changes saved, can follow an organization owner moving it onto a restricted runner pool. Terraform then tries to change or clear the stored pool ID, which isn't allowed; a first apply or `settings = {}` hits the same limit. Setting `environment_id` to the pool's `ccpool_` ID ends the failures. The error code to look for in this beta, Claude Enterprise-only API is `runner_pool_restricted`.